"Workspace settings failed to update", with no further detail, is one of two save errors that share a remedy in Enterprise Frontier Safeguards (beta) customer-owned storage on Amazon S3. The other error says that Anthropic can't check the bucket's setup. For either one, confirm that your bucket remains selected under **Sealed Safety Data storage** and under **Safety Case and Transcript storage**, then save again. An error that returns after that second save should go to your Anthropic account team.